One dropdown labeled "Role" sits in the mockup of a credit union's admin overview, and the developer expects it to show everything from owner status to the custom "Branch Analyst" role that IT defined in Claude Enterprise.

The Compliance API keeps these as two independent axes, so the screen needs two columns. The `organization_role` field on a List organization users record holds the built-in membership level within the listed organization. Its value is one of:

`admin`, `billing`, `claude_code_user`, `developer`, `managed`, `membership_admin`, `owner`, `primary_owner`, or `user`.

Custom role-based access control (RBAC) role assignments come from a different endpoint, List roles. "Branch Analyst" belongs there and is not a value of `organization_role`. To fill both columns, the Compliance Access Key needs `read:compliance_user_data` for the users call and `read:compliance_org_data` for the roles call.